# Worked example: one Claude plugin in chat, Cowork, and Claude Code

The `expense-reports` plugin pairs a remote MCP server with a skill and a command. This example follows those three pieces through the Claude apps.

**The connector.** `.mcp.json`, at the plugin root, points to the server by URL. It carries no API keys or secrets, since each person who installs the plugin gets a copy of its files.

```json
{
  "mcpServers": {
    "expenses": {
      "type": "http",
      "url": "https://mcp.example.com/mcp"
    }
  }
}
```

On claude.ai and in Cowork, `expenses` shows up under **Connectors** on the plugin's page. Each user adds or connects it there and signs in through the server's OAuth flow. Claude Code loads the server along with the plugin.

**The skill.** `skills/file-expense/SKILL.md` tells Claude to read a receipt and call the connector's `create_report` tool. Claude chooses when to load a skill by its `description`, so this one names user situations: "File an expense report. Use when the user mentions a receipt, reimbursement, or expense, or asks to submit spending for approval." A user who attaches a receipt and asks for reimbursement is in one of those situations.

**The command.** A single Markdown file, `commands/summarize.md`, has a `description` in its frontmatter:

```markdown
---
description: Summarize this month's expense reports
---

List this month's expense reports with their totals and approval status, then summarize them in three sentences.
```

A user in Cowork or Claude Code types `/expense-reports:summarize` to run it. In chat, the same file loads as a skill, and Claude applies it when the task fits.